The lead-finder skill in Anthropic's Small Business plugin calls a fabricated email address "the most damaging failure in the skill." A fabricated address is one constructed from a company's naming pattern and presented on a prospect list as fact. According to the skill, sending to guessed addresses at volume gets the owner's sending domain flagged. That hurts the owner's real customer email for months, and the owner will not connect the damage to a prospect list from six weeks ago.